Google sign-in (OAuth) is the fastest way to connect Google Drive, Google Calendar, or Gmail to Claude Tag. An admin signs in with a Google account that has access to the content Claude needs, preferably a dedicated account rather than the admin's own. A GCP service-account key is the other route. It fits an organization that wants a dedicated non-human identity in Google with auditable access, or one that needs domain-wide delegation across its Google Workspace.